Marco maintains several Model Context Protocol (MCP) servers and has found four other people ready to co-write a protocol proposal with him. He has been posting the idea in random chat channels, hoping someone will set up a dedicated space.

What he wants is an MCP Working Group, a group that collaborates on concrete deliverables. Under SEP-1302 (created 2025-08-05, Final, kept as a historical record), creation begins with a template posted in the #wg-ig-group-creation Discord channel. Marco fills in four items:

- Facilitator(s), the informal leads who shepherd or speak for the group
- Maintainer(s), official representatives from the MCP steering group; this field is optional
- An explanation of interest or use cases, ideally from an Interest Group (a discussion group), though it can come from anywhere
- The first Issue, PR or SEP (MCP proposal) that the group intends to procure